**MCP Working Group formal votes: what triggers one, what passes, and can a Core Maintainer's comment override it?**

SEP-2149, the Final Model Context Protocol governance proposal created 2025-01-15, triggers a formal vote in two cases. One is a WG Member (a group's sustained contributor) blocking a proposal during the lazy consensus period, in which silence counts as consent. The other is a request from a Lead or from three or more WG Members.

Quorum is 50% of active WG Members. Routine matters pass by simple majority, while scope changes need a 2/3 majority. All votes are documented with rationale. Core Maintainer feedback is advisory unless it is explicitly stated as binding, so an ordinary comment does not decide the outcome.